# Matching Risks to Controls in an MCP Tunnel Deployment

An MCP tunnel on Claude Platform (research preview) arrives with three strong architectural defaults: outbound-only connectivity, end-to-end encryption and IP validation. How secure the tunnel stack ends up also rests on the operator's configuration and practices. One way to study the recommended controls is to begin with a worry and find the control that answers it.

**Worry: the proxy is tricked into sending requests to an unintended address.**
This is SSRF, server-side request forgery. The proxy's primary defense is `upstream.allowed_ips`. Fill it with the smallest CIDR ranges that cover the MCP servers. If a few servers occupy a small block of addresses, list that block and not the whole surrounding network.

**Worry: a tunnel component can talk to too much of the network.**
Limit the proxy and cloudflared to the destinations listed in the tunnel's network requirements. Kubernetes deployments do this with NetworkPolicy, and Docker Compose deployments do it with host firewall rules.

**Worry: transport authentication is the only check in front of the data.**
Require OAuth on every upstream MCP server (each server behind the tunnel), following the MCP authorization spec at https://modelcontextprotocol.io/specification/2025-11-25/basic/authorization. This adds defense in depth on top of the tunnel's transport authentication and permits user-level authorization at the data layer.

**Worry: a server offers more than its job calls for.**
Trim its scope. An MCP server should expose only the tools and data required for its purpose.